**Comparison: three time-related faults in Claude for Manufacturing**

The shared file `absent-is-not-zero.md` in Anthropic's Claude for Manufacturing plugin deals with several ways that time can undermine a report. Three of them call for different responses from the plugin's skills.

| Fault | What has gone wrong | What the skill does |
|---|---|---|
| Unestablished alignment | Timestamps from different data sources cannot be shown to line up | Refuses to correlate across those sources |
| Window gap | An export does not yet cover some of the dates being compared | Explains the gap and advises a re-run after the next export |
| Stale export | A scheduled file has stopped refreshing | States its date and age, and suggests checking the job |

**Alignment** across systems is what the file calls the highest-risk correctness issue in the build. A misaligned timestamp is a hole that looks like a value, so the file treats time as a question of correctness and not of formatting. A confident but spurious correlation is judged worse than no correlation, because it ends an investigation.

**A window gap** appears in a made-up example where production and the ERP (enterprise resource planning system) agree on 412 of 447 work orders. The remaining 35 date from 1–3 September, which the production export does not cover yet, so the report calls it a window gap and not a data problem. Writing only "35 mismatches found" is described as true and useless.

**A stale export** has its own invented case: an inspection export last refreshed on 14 August, nineteen days earlier. The report marks every quality figure as of that date and suggests checking whether the scheduled job still runs, which tells the reader how far to trust the figures.